`504 Gateway time-out` from Zoom Scribe fast mode likely means that the request reached the backend but synchronous processing took too long for the edge/proxy path, according to the partner-built Zoom plugin's Scribe troubleshooting guide (anthropics/knowledge-work-plugins). Public HTTPS can time out even with a valid request path and a healthy backend. The guide's observed hosted sample timings were ~26s for a ~17.2 MB MP4, ~26-37s for a ~38.6 MB MP4, and ~32-34s backend completion for a ~59.2 MB MP4, where some browser requests still timed out first.